**Audio events in the Zoom Video SDK for Web**

`current-audio-change`, `active-speaker`, `host-ask-unmute-audio` and `auto-play-audio-failed` are the audio events of the Zoom Video SDK for Web, as listed in the Zoom plugin's API reference. The first signals a change in audio state, with optional `source` and `type` fields. The second supplies the active speakers as an array, the third fires when the host asks for unmute, and the fourth fires without a payload when auto-play is blocked.

```
current-audio-change    {action, source?, type?}
active-speaker          ActiveSpeaker[]
host-ask-unmute-audio   {reason}
auto-play-audio-failed  (none)
```